Requests for a dashboard or a new data source often sit in data engineering backlogs for weeks or months. Generative AI adoption was adding to the strain, Anthropic said in a customer case study, since data teams have to handle the data that AI systems produce and also build the pipelines that feed them. The data integration company Matillion concluded that traditional approaches couldn't scale to meet this demand and built Maia, its AI assistant powered by Claude.